# Code review: a paging script for Managed Agents thread events on Amazon Bedrock

A teammate submitted a shell script that downloads a thread's events from the beta Claude Managed Agents API on Amazon Bedrock. Its request URL ended in `/events?limit=5000&page=2`.

**Comment 1: `limit=5000` is out of range.** `limit` caps the results per page, is an int32, and cannot exceed 1000. Since 1000 is also the default, a script that wants the largest pages can drop the parameter.

**Comment 2: `page=2` is not a cursor.** The `page` parameter expects the opaque value that an earlier response returned in `next_page`. Leave `page` off the first request, then copy each cursor into the following one. Paging runs forward only.

**Comment 3: the headers are fine.** `anthropic-version` (a string) and `anthropic-beta` (an array of AnthropicBeta values) are optional, and the script's values, `2026-10-21` and `managed-agents-2026-04-01`, can stay.

The corrected first request has no query string:

```bash
curl https://bedrock.$AWS_REGION.amazonaws.com/anthropic/v1/sessions/$SESSION_ID/threads/$THREAD_ID/events \
    -H 'anthropic-version: 2026-10-21' \
    -H 'anthropic-beta: managed-agents-2026-04-01' \
    --aws-sigv4 "aws:amz:$AWS_REGION:bedrock" \
    --user "$AWS_ACCESS_KEY_ID:$AWS_SECRET_ACCESS_KEY" \
    -H "x-amz-security-token: $AWS_SESSION_TOKEN"
```

Later requests keep every option and change only the URL, where `NEXT_PAGE` holds the previous response's `next_page`:

```bash
URL="https://bedrock.$AWS_REGION.amazonaws.com/anthropic/v1/sessions/$SESSION_ID/threads/$THREAD_ID/events?page=$NEXT_PAGE"
```

The loop should end at the first response that has no `next_page` field.